**Changing one assumption**

A portfolio manager receives an agent-built valuation workbook and wants to try a different revenue figure. She has been caught before by numbers typed straight into calculation rows and asks where the assumptions are meant to sit.

The xlsx-author skill, which belongs to the earnings-reviewer plugin in Anthropic's financial-services repository and guides Claude when it writes `.xlsx` files headless, forbids hardcodes in calculation cells. A hardcode is a value entered directly rather than computed. Each calculation cell has to be a formula, and each input has to live on an Inputs tab. The skill's example shows the split:

```python
ws["B2"] = "Revenue"; ws["C2"] = 1_250_000_000
calc["C5"] = "=Inputs!C2*(1+Inputs!C3)"
```

Revenue sits in `C2` on Inputs, and the DCF sheet refers to it, so she makes her change on the Inputs tab.